Redrawing sweep plots can be free, and adding or swapping a model can require running only the configurations not yet covered, provided running and plotting live in different scripts. One script is given a trial identifier and produces a `sweep_results_<trial>.json` for that trial, passing over finished cells if it is started again. The other collects those JSON files with a glob, averages over the trials and draws the charts. This runner-and-plotter split is recommended by `references/sweep.md` in the eval-audit-and-sweep Claude Code skill.